**Review of a Keycloak test plan for Claude Managed Agents**

An administrator has configured a Keycloak realm to accept workload authorization grants, which a self-hosted Claude Managed Agents deployment signs. The draft test plan reads:

```text
1. Put the realm into use; run tests the week after.
2. Skip the operator's tests.
3. Keep the all-roles test user for next time.
4. If one test fails, fix it and rerun that test.
5. After upgrades, retest during the working day.
```

**Lines 1 and 2.** The order is wrong. The tests for accepting grants come before use, and the operator's tests are part of them. One of those is the scope test, in which the operator adds the scope `roles`. The realm passes only if the result is `invalid_scope`.

**Line 3.** The test agent's user is created like any other agent's user, but it holds the role of every scope. Whoever is able to start that agent's sessions therefore has all the scopes. Delete the user whenever testing ends, and add it again for the next round.

**Line 4.** Rerunning one test isn't enough. After fixing the check that failed, repeat every test.

**Line 5.** Retesting after any upgrade is correct, but it has to happen while no agent works. Only the role removal test is limited to the test user. The other changes alter the scope mappers, the **Custom audience mapping**, or the claim executor, and each can stop any agent.